A museum's exhibition team works in a single Claude Enterprise project, yet the usage viewer that an in-house developer built shows a dozen rows for it, all under the curator who owns the project.

That matches how the Compliance API represents the new projects experience. The project's conversation and each of its threads run as one or more remote sessions. On `GET /v1/compliance/apps/sessions/remote`, each such session has:

- `product_surface` equal to `claude_projects`
- `claude_project_id` equal to the project's ID (prefix `chan_`)
- `user` identifying the project's owner
- `agent_id` equal to `null`

The viewer can group rows by `claude_project_id`, and it should read `user` as the owner of the project.

A thread that runs on a user's machine can also appear as a local session under `/v1/compliance/apps/sessions/local`. No field links the remote record to the local one. Coverage of some products is in beta.